**Not handing the key back after the Ruby SDK has dropped it**

After a redirect to a different origin, even `http` to `https` on one host, the Anthropic Ruby SDK for Claude API version `2026-10-21` has removed `Authorization` and so the API key. Code that moves the key to `x-api-key` should leave such a request alone. Put this check first in the lambda given as `middleware:` to `Anthropic::Client.new`, where `req` is the request and `nxt` is the next handler:

```ruby
next nxt.call(req) unless req.headers["authorization"] == "Bearer #{api_key}"
```